Creating a skill for Claude takes only a folder and one file. That file combines YAML frontmatter, set between `---` lines, with markdown giving the instructions, examples and guidelines for Claude to follow while the skill is active. Its opening looks like this:

```markdown
---
name: my-skill-name
description: A clear description of what this skill does and when to use it
---

# My Skill Name

[Add your instructions here that Claude will follow when this skill is active]
```

The file is named `SKILL.md`, and Anthropic supplies a starting version as the template-skill in its anthropics/skills repository.